**`RBACRole` object returned by Get RBAC Role**

`RBACRole` is the object that the Claude API's Get RBAC Role endpoint (`GET /v1/organizations/rbac_roles/{rbac_role_id}`, Claude Enterprise organizations only) returns on success. It describes one role-based access control (RBAC) Role. The example HTTP 200 response shows six fields: `id`, `created_at`, `display_name`, `source`, `type` and `updated_at`.

```json
{
  "id": "rbac_role_016J8xVtKpDq3Wy9ZmN2hR4s",
  "created_at": "2024-10-30T23:58:27.427722Z",
  "display_name": "Project Editor",
  "source": {
    "type": "built_in"
  },
  "type": "rbac_role",
  "updated_at": "2024-10-30T23:58:27.427722Z"
}
```